Suppose work on an interactive UI suggests that a transport, the lifecycle, or the base semantics of the Model Context Protocol (MCP) should change. That kind of change goes through the SEP proposal process, and either the relevant group or the Core Maintainers own it. It cannot be settled as extension work, because core protocol ownership is explicitly out of scope for the MCP Apps Working Group.